A department manager suspects her team's monthly routine could be faster, but she has no idea which of the company's existing tools might apply or how to describe the routine to the people who build them.

MVB Bank built something for this gap, according to Anthropic's MVB Bank case study. The bank makes reusable "digital workers," automations for routine manual work, most of them on Claude. Reuse depends on knowing where an existing worker fits, so MVB built a second digital worker to find that fit. It does three things. It guides a team through mapping its process. It spots where the process can improve. And it recommends solutions drawn from the technology and digital workers MVB already has. A manager at MVB in her position would come away with a mapped process and suggestions taken from what the bank already has.